If you are not setting up Workload Identity Federation for an MCP tunnel on Claude Platform (research preview), you can provide static credentials instead. Take the tunnel token from the Claude Console, register a CA there, and supply a server certificate signed by that CA. This is the manual method, the second option alongside the recommended programmatic access.